Two teams adopting the same new model can face different work. A team leaving Claude Sonnet 5.5 removes the `between_tools` thinking type, while a team leaving Claude Opus 4.6 replaces thinking budgets with an effort level. Both also complete the steps shared by every starting model. Seven Opus models (5.5, 5, 4.8, 4.7, 4.6, 4.5, 4.1) and three Sonnet models (5.6, 5.5, 5) each have their own path through the Messages API migration checklist for Claude Opus 5.6, model ID `claude-opus-5-6`.